**I thought `/rewind` would undo anything Claude Code did with `sed -i`, since it shows a diff preview first. Why didn't my file come back?**

That was the older behavior. Claude Code 2.1.309 (October 22, 2026) changed how `sed -i`, the in-place editing form of `sed`, is handled. It stopped showing a simulated file-edit preview, and the command began getting the standard Bash permission prompt and running as written. The change also affected recovery: like other edits made through Bash, a `sed -i` edit is no longer restored by `/rewind`. Read the command in the Bash prompt before approving it, because on 2.1.309 and later `/rewind` won't reverse what it changes.